An external key config in the Claude API can be deleted only when no workspace references it. While even one workspace still points to the config, a deletion attempt is rejected. The operation that performs the removal, and that enforces this rule, is Delete External Key. It is called by sending a `DELETE` request to `/v1/organizations/external_keys/{external_key_id}` with the key's ID in the final path segment.